**How many nested folders fit inside a plugin?**

Eleven folders plus the file name reach the maximum depth for a path in a plugin upload. When the archive is wrapped in one top-level folder, that wrapper takes a level and leaves ten folders beneath it. The cap behind this arithmetic is the Claude Enterprise Plugins API's path depth limit of 12 levels. A wrapper also eats into the 472 characters allowed for a whole path. Separately, no single file name may exceed 255 characters.